**Planning the last stretch of an `anthropic` Python SDK 1.x migration: where the time goes**

Headers, Amazon Bedrock and final verification are small parts of a move from 0.x to 1.x of the `anthropic` Python SDK, but their cost varies by project. This guide helps size them.

**Custom headers: usually no work.** The SDK now merges header names case-insensitively, and most code is unaffected. Budget time only if a search finds one name spelled in two casings with both lines expected, or header values that are `bytes`. The `bytes` case is a breaking change, since such values raise on 1.x, but the edit is mechanical: call `.decode()` on the value.

**Bedrock regions: investigation more than editing.** A region is now required. For every `AnthropicBedrock()` or `AsyncAnthropicBedrock()` that lacks `aws_region=`, someone has to read the env files, Dockerfiles, deployment manifests and AWS profile config. Where one of those provides a region, the call needs no change. Where none does, plan to add `aws_region=` or set `AWS_REGION`.

**Bedrock streaming: a deletion or a decision.** Unknown event types are no longer yielded, and the only known one is the `amazon-bedrock-invocationMetrics` frame. If the code merely filtered that frame out, delete the filter. If it consumed the metrics, they are gone on 1.x; raise this with the owner early, and note that the SDK asks affected users to open an issue.

**Verification: always needed.** Reserve time to repeat the searches for old patterns over the upgraded scope and to get a passing result from:

```bash
python -m compileall -q <scope>
```

Add a type-checker run if the project has one configured, and a test run if the suite works without credentials.